While writing a risk checklist for a bike-share operator, a developer marks "workspace data can't be removed by staff" as covered. His evidence: he tried to disconnect the workspace in claude.ai and was refused.

The test covered only one route. Claude Tag read-only mode refuses disconnecting a workspace or Enterprise Grid in claude.ai, but it allows uninstalling Claude's Slack app. That uninstall can disconnect a workspace and delete the workspace's data. The mode therefore offers no protection against this loss.

His checklist needs a separate line for the uninstall, noting that it stays possible while the mode is on and that disconnection and deletion can follow. Read-only mode belongs to the Claude Tag API, which is in beta and available only to Claude Enterprise organizations.